**stdio, SSE, HTTP, WebSocket: which MCP server type should a Claude Code plugin use?**

Match the type to the use case. That is the conclusion of the server types reference in the plugin-dev toolkit's mcp-integration skill, which pairs them as follows:

- **stdio** (standard input/output, run as a local child process) is for local, custom or NPM-packaged servers.
- **SSE** (server-sent events) is for hosted services with OAuth.
- **HTTP** is for REST APIs with token auth.
- **WebSocket** is for real-time bidirectional communication.

A server distributed with the plugin therefore points to stdio, while a hosted service that needs OAuth points to SSE. The reference also advises testing thoroughly and handling errors gracefully.